**Q: I'm replaying a saved Claude conversation that contains `tool_use` and `tool_result` blocks, just to get a summary. Must I resend all the old tool definitions?**

No. As of February 27, 2025, the Messages API stopped requiring you to provide any `tools` when a request includes `tool_use` and `tool_result` blocks. Your saved history can go in with those blocks intact and the `tools` parameter left out.

The same release added a `none` option to the `tool_choice` parameter. Choosing `none` prevents Claude from calling any tools. That option suits your case if you do send `tools` along with the request but want to be sure the summary turn makes no tool call.